Kwame's pipeline can start a Claude session on his team's test machine, but the command returns before any answer exists. He was about to write code that asks a remote service for the answer, though the session runs on the same host as his script.

A Claude Code Stop hook is the simpler route for testing a self-hosted environment (public beta, Team and Enterprise plans). When Claude finishes a turn, the hook receives JSON on stdin, and the `last_assistant_message` field holds the final assistant message. A capture hook on the test runner appends that text to `$E2E_REPLY_DIR/<session_id>.txt`:

```sh
jq -r '.last_assistant_message // empty' >> "$E2E_REPLY_DIR/$sid.txt" 2>/dev/null
```

Here `sid` is the session ID in `session_...` form. Kwame's test driver, located on the same host as the runner, reads the file and never calls the Anthropic API for the reply.